# Checklist: Before You Merge a Hill-Climbed Change

You own a Claude-powered app, and a `/claude-api hillclimb` run has just finished iterating on it against a fixed eval. Work through these four checks with the final report open.

**1. Is the gain real?** Find the score on the held-out test cases at baseline and at the winning round. Each should have a confidence interval, and the difference between them is the result. Overlapping intervals, or a paired test over cases that isn't significant, put that difference within noise of zero. In that situation the report should state it plainly and advise against merging.

**2. Can you tell why each change helps?** Every change that is currently applied should come with a one-sentence reason, taken from the `change.md` file written for its round. The report exists so that you can trust the diff, and a line like "reworded the system prompt" gives you nothing to evaluate. Ask for the specific mechanism.

**3. Can you see the improvement yourself?** Look for two or three transcript pairs. Each pair shows one prompt answered by the baseline and by the winning version, side by side, on a case that exercises the behavior the changes aimed at. Reading them lets you confirm the quality difference rather than accept a number on faith.

**4. Will the eval survive the pull request?** If the eval and flow directory are not in the repository yet, you have three options: commit the eval, commit the eval with its transcripts, or commit nothing. Check current file counts and sizes first, since several rounds have now accumulated. Committing the eval is the recommended choice. The harness change delivers half the value, and the other half is re-baselining on the next model without rebuilding the eval.